**Permissions, sandbox and credentials: three layers in Claude Code managed settings**

Anthropic's AI-native SDLC playbook (August 21, 2026) gives an example of Claude Code managed settings for a regulated enterprise. The platform team deploys them through MDM or the admin console, and engineers cannot edit or override them. An excerpt:

```json
{
  "permissions": {
    "deny": ["Read(.env*)", "Read(./secrets/**)", "WebFetch", "Bash(curl *)", "Bash(wget *)"],
    "allow": ["Bash(git *)", "Bash(make build)", "Bash(make test)", "Bash(make lint)"],
    "disableBypassPermissionsMode": "disable"
  },
  "allowManagedPermissionRulesOnly": true,
  "sandbox": {
    "enabled": true,
    "failIfUnavailable": true,
    "allowUnsandboxedCommands": false,
    "network": { "allowedDomains": ["git.internal.example.com", "registry.npmjs.org"] },
    "credentials": {
      "files": [
        { "path": "~/.ssh", "mode": "deny" },
        { "path": "~/.aws/credentials", "mode": "deny" }
      ],
      "envVars": [ { "name": "GITHUB_TOKEN", "mode": "deny" } ]
    }
  }
}
```

The first layer is tool permissions. The deny list keeps secrets out of the agent's context and blocks arbitrary network egress through tools, while the allow list pre-approves the safe inner loop so that engineers aren't worn down by prompts. Together, `disableBypassPermissionsMode` and `allowManagedPermissionRulesOnly` stop any engineer, project file or command-line flag from widening the rules.

Permissions leave a gap, because denying `WebFetch` does nothing about a shell command that reaches the network. The sandbox covers it with an OS-level domain allowlist that blocks egress outright. With `failIfUnavailable` true, Claude Code won't start if the sandbox cannot initialize, and with `allowUnsandboxedCommands` false, a command that fails in the sandbox gets no retry outside it.

A second gap concerns secrets. `permissions.deny` governs Claude's file tools, yet by default a sandboxed shell command could still read `~/.ssh` or `~/.aws/credentials`. The `credentials` block denies those reads and removes named secrets such as `GITHUB_TOKEN` from every sandboxed command's environment.

The playbook presents this as a starting point to tailor, not a recommendation to copy, since each deny costs capability and the right balance depends on the repo's data classification. All keys, managed-only ones included, are documented at code.claude.com/docs/en/settings.